**Which gateway log entry explains a failed compaction?**

*Claude Desktop on third-party (3P) showed `Your context window is full`. I have the LLM gateway logs open. What do I search for, and what does a 504 tell me?*

That card means the session tried to compact, or shorten the conversation by summarizing it, and the summary request failed. Find the session's last `POST /v1/messages` request before the failure and read the response to it. The error there points to the cause. A timeout, a `504`, or a `524` all mean the same thing: a proxy or load balancer on the route closed the summary response before it finished. In that case, turn your attention to streaming and timeouts on those proxies and load balancers.